Three engineers maintain an AI helper for a game studio's build pipeline. Its prompt and tool settings are buried in a C# startup routine, and reviewers keep missing edits to them among unrelated code changes. They want the helper's definition to have its own history in their repository.

For Claude Managed Agents (beta), the recommended approach matches that wish: define agents and environments as version-controlled files, and sync them to the platform with the `ant apply` CLI command. Agents are persistent objects that you create once and reference by ID, so their definitions don't need to be rebuilt each time the application runs.

If the studio must create them from code with the Anthropic C# SDK, the calls to `client.Beta.Agents.Create` and `client.Beta.Environments.Create` belong in a setup step. That step stores the returned `agent.ID` and `environment.ID`, and the pipeline reads those IDs when it starts sessions.